The list endpoints of Anthropic's Compliance API return neither a `total_count` field nor a checksum. An integration that needs to attest that an export run finished must keep its own log instead. That log should hold the cursor the run started from, the terminal `last_id`, how many records were exported, the timestamp of the run, and the `request-id` of the final page fetched.